Dimitri, a front-end developer on a single-page webinar dashboard, notices a `+` and a trailing `=` in the values his Zoom login code generates and asks whether those characters belong there. His app uses PKCE (Proof Key for Code Exchange), where the `code_verifier` is a random secret and the `code_challenge` is its hash.

The format test in the Zoom plugin's PKCE guide, from Anthropic's knowledge-work-plugins repository, expects both values to match `/^[A-Za-z0-9_-]+$/`. That pattern admits only letters, digits, underscores and hyphens, so Dimitri's strings would fail it. The test looks like this:

```javascript
const { code_verifier, code_challenge } = generatePKCE();

console.log('Verifier chars:', /^[A-Za-z0-9_-]+$/.test(code_verifier)); // true
console.log('Challenge chars:', /^[A-Za-z0-9_-]+$/.test(code_challenge)); // true
```

Both lines should print `true`.